A zip archive is the format in which the Claude platform delivers the content of a skill version. To obtain it, a developer adds `/content` to the path of that version and sends a GET request, replacing `{skill_id}` and `{version}` with the skill and version wanted:

```
GET /v1/skills/{skill_id}/versions/{version}/content
```

The beta Skills API calls this operation Download Skill Version Content.